`claude plugin eval`, a Claude Code command, gained a minimum git version in release 2.1.283. When git is installed, the command requires git 2.31 or later. A run on an older git is refused, and the refusal comes with a message naming the version.

```
claude plugin eval
```